**I'm completely new to the Ads by Markifact plugin and don't know where to begin. Is there anything built in that shows me around?**

There is. Ads by Markifact, Markifact's advertising plugin for Claude, includes a component named `getting-started`, which is intended for onboarding or for guidance on the plugin's workflow. It teaches how to use the plugin to discover marketing operations and run them, how to select connections and accounts, and how to work with files. A first-time user can turn to `getting-started` for onboarding, and someone who already uses the plugin can turn to it for guidance on how the workflow goes.